**Q: We installed this machine recently and it has no repair record yet. Is there anything for the Claude for Manufacturing diagnosis skill to look up?**

There is, if you own other machines of the same model. When it mines maintenance history, the breakdown-diagnosis skill in Anthropic's Claude for Manufacturing plugin searches the failed asset first and then its siblings, meaning other assets of the same model. In the skill's words, "a new machine with no history is not a dead end."

Past records are weighted by recency and by how similar the symptom is. The skill pays particular attention to close-out notes, the free text that technicians wrote when finishing earlier jobs, and calls them the highest-value input here and the least used anywhere.